**Prerelease versions for registry-only updates (MCP Registry)**

A semantic prerelease version such as `1.2.3-1` suits a Model Context Protocol (MCP) server that will be published several times without a change to its underlying package or remote URL, for example to update other metadata. The package `version` stays the same:

```json
{
  "version": "1.2.3-1",
  "packages": [
    {
      "registryType": "npm",
      "identifier": "@my-username/my-server",
      "version": "1.2.3",
      "transport": {
        "type": "stdio"
      }
    }
  ]
}
```

Warning: semantic versioning sorts `1.2.3-1` before `1.2.3`. In the MCP Registry (preview), a prerelease published after its corresponding regular version is not marked "latest".